**Three environments in the list, and a fourth is needed**

Bilal has the `developer` role on the self-hosted Claude Managed Agents server used by a sports-league statistics site. He can see all three environments in the browser console, wants a new one for an experiment, and isn't sure which of the existing ones has anything running behind it.

Seeing the whole list is expected: people with the `developer` or `user` role see every environment. Creating one is a job for an administrator, so Bilal sends his request to one.

An administrator can answer his second question too, by opening an environment in the console and checking its **Workers** tab. Workers matter because a blank agent's built-in tools, such as `bash`, run on them. In an environment that no worker is polling, the first tool call waits until a worker runs it.